**How does Claude Managed Agents match my tool's output to the call that asked for it? And can I hand back a bare string?**

The match is made by ID, and the output goes in a list of content blocks. When a session in Claude Managed Agents (beta) emits an `agent.custom_tool_use` event, read the tool's arguments from `event.input` and run your function. Then send a `user.custom_tool_result` event with `client.beta.sessions.events.send(...)`. Set `custom_tool_use_id` to the `id` of the event you are answering, and wrap a string result in a `text` block. This Python handler answers a call to a custom `get_weather(city)` function:

```python
if event.type == "agent.custom_tool_use":
    result = get_weather(**event.input)
    client.beta.sessions.events.send(
        session.id,
        events=[
            {
                "type": "user.custom_tool_result",
                "custom_tool_use_id": event.id,
                "content": [{"type": "text", "text": result}],
            }
        ],
    )
```